`OTEL_RESOURCE_ATTRIBUTES` is the environment variable that attaches user identity to Claude Code's OpenTelemetry events when the session authenticates with a direct API key, or against Amazon Bedrock, Google Cloud's Agent Platform, or Microsoft Foundry. In those sessions the `user.id` attribute identifies only the installation, not the person. An administrator sets the variable per user in the managed settings file and puts any team attributes in the same value. Sessions signed in to a Claude apps gateway through `/login` already include user identity.